**Q: As a site coordinator, I'd like to know what monitors check and what we must open up to them. What does the NIH/FDA template in Anthropic's clinical-trial-protocol skill suggest?**

The customizable example text in Section 10.1.8 of the template (anthropics/healthcare GitHub repository) has monitors follow written Standard Operating Procedures. They verify that trial conduct, data, and biological specimen handling comply with the protocol, International Conference on Harmonisation Good Clinical Practice (ICH GCP), and applicable regulatory requirements, such as Good Laboratory Practices (GLP) and Good Manufacturing Practices (GMP). The investigational site provides direct access to all trial related sites, source data/documents, and reports. That access serves monitoring and auditing by the sponsor and inspection by local and regulatory authorities.